Premium seats on the Claude Team plan are the seat type that includes five times the usage of a standard seat. As of Anthropic's January 28, 2026 update, a premium seat was priced at $100 per month with an annual discount, or $125 per month billed monthly. The annual discount on premium seats was new, introduced in that same announcement.